**Q: I'm new to Zoom development on Windows. Is there a worked example of drawing meeting video in my own window, and what does it cover?**

Yes. The Zoom plugin in the partner-built folder of Anthropic's knowledge-work-plugins GitHub repository has a Zoom Meeting SDK (Windows) skill, and that skill includes a C++ example titled "Custom UI Video Rendering". The sample app does five things. It creates its own Win32 window, and it uses `ICustomizedVideoContainer` to hold video that the SDK renders. It shows an active speaker element, which automatically follows whoever is talking, and it shows a gallery element for each participant. Finally, it handles screen sharing through `ICustomizedShareRender`. The listed prerequisites are the skill's Custom UI Architecture and Authentication Pattern pages.